# Troubleshooting: Claude Code Cannot Refresh or Keep a Login

These entries apply to the Claude Code CLI, the Desktop app and cloud sessions, since all three wrap the same CLI. Each message is an authentication error.

**Another process is refreshing the login.**

```
Could not refresh your login because another Claude Code process is refreshing it
Failed to refresh OAuth token: another Claude Code process is refreshing it or exited mid-refresh
```

The refresh collided with a second Claude Code process. The longer wording also covers a process that quit partway through its refresh.

**Storage is full.**

```
Could not refresh your login: the disk that holds the Claude Code config directory (~/.claude by default), or your disk quota on it, is full
```

The same text can follow the prefix `Failed to refresh OAuth token:`. Two causes are possible: the disk holding the config directory has no room, or your own quota on that disk is used up. Because the opening words match the collision messages, read to the end of the line before acting.

**An Anthropic profile login expired.**

```
Anthropic profile login expired · Re-authenticate your Anthropic profile
Login expired · Run /login to sign in again, or re-authenticate your Anthropic profile
Anthropic profile login expired · Run /login to use your claude.ai account instead, or re-authenticate the profile
```

All three let you re-authenticate the profile. Only the second and third offer `/login`, either to sign in again or to switch to a claude.ai account.

**A Cloud gateway session ended.**

`Cloud gateway session expired — run /login to reconnect.` is resolved by running `/login`. The related messages `Cloud gateway <url> no longer accepts this session` and `Gateway refused the request` belong to the authentication category as well.